API billing and harness accounting are two bases on which a Claude eval run can be costed, and they may disagree materially for the very same run. The API bills cache reads and writes using exact token counts from the cache breakpoints, while an eval harness's ledger may count them another way. Absolute costs should be quoted only after checking how the ledger prices cache reads and writes. Ratios between cells (model and effort pairings) costed on one shared basis are more robust than absolutes.